Someone teaching an evening course on web development was looking for one short video that showed a whole application being made, from an empty start to a deployed result, brief enough to fit inside a single class. The Code w/ Claude 2026 San Francisco session "Building with Claude on Google Cloud" was billed that way: "A live build from zero to deployed in thirty minutes." The thing to be built was a feedback app spanning five roles and the full software lifecycle, and attendees were told they could test the finished app at the end of the session. Ivan Nardini of Google Cloud presented it on May 6, 2026. Because the slot ran thirty minutes, the recording linked from the session's claude.com page suited the teacher's schedule.